# What determines how many messages you can send in the Claude apps

Claude does not give every person the same number of messages. The starting point is the plan: Free, Pro, Max, Ultra, Team and Enterprise each come with their own usage, so the number of messages a person can send differs from plan to plan.

Within a plan, the nature of the work also affects usage limits. Three factors concern the amount of material involved: the length of the message, the size of any attached files, and the current length of the conversation. Two concern settings: the model chosen and the effort level. The rest concern what Claude is asked to do, namely using tools such as Research or web search, creating and using artifacts, and carrying out multi-step tasks like running code, creating files or browsing websites. A count of messages alone therefore does not describe how much of a limit has been consumed.

Two mechanisms help a person get more from the same limit. The first is caching of project content. A document uploaded to a Claude project is cached, and when it is referenced again while still cached, the cached portions count less against the limit than new content does. This benefit has a boundary: caches expire after a period of inactivity, and the first message after a long break counts the project content in full again.

The second is memory within a single chat, which all users have regardless of plan. Claude remembers context from earlier in the same conversation, so information given once does not have to be typed again. A phrase such as "As mentioned earlier" is enough to build on an earlier part of the chat.